`mcp/sdk`, the official MCP PHP SDK, and `mcp`, the official Ruby gem, are the Model Context Protocol (MCP) libraries used by the Anthropic SDK's client-side MCP helpers in those two languages. The helpers convert between MCP types and Claude API types. For PHP, install with Composer:

```bash
composer require "anthropic-ai/sdk" "guzzlehttp/guzzle:^7" "mcp/sdk"
```

For Ruby, add both gems:

```bash
bundle add anthropic mcp
```